A translation agency submits several documents to its agent at once, and every session uses the same stored glossary. The developer assumed each job got a private folder, then found one job's files sitting beside another's.

This follows from how the sample webhook handler for self-hosted workers in Claude Managed Agents (beta) operates. All claimed work items run in a single process, and items from separate webhook deliveries run at the same time. Those sessions see one filesystem, including `/workspace` and `/mnt/memory`. Isolation needs attention when sessions attach the same memory store, as the agency's do with the glossary.

For stronger separation, the platform offers the sandbox-per-session pattern, in which a poller launches a fresh sandbox for every claimed session. It provides a fresh filesystem, resource limits or per-session network controls, and the `ant` CLI and the Python, TypeScript and Go SDKs all support it.